Health Data Avatar, abbreviated HDA, is a plugin listed in the Claude marketplace. It connects Claude to a user's complete longitudinal health history, meaning the person's medical record as it extends over time. The tagline on its listing reads "Your complete health history structured for Claude." HDA's listing states that the aim of the connection is to "ensure every important detail is finally visible."